`/employment-legal:investigation-query` is the command that invokes the `investigation-query` skill of the Employment Counsel Plugin in Anthropic's claude-for-legal repository. Its argument hint is `"[matter name] [question]"`, which means the user gives the name of the matter first and the question about the investigation log second. One of the skill's examples shows the shape:

```
/employment-legal:investigation-query [matter name]
What do we still need?
```